A film crew's call-sheet agent has home-made code that chops the planning model's advice at a fixed length. The last steps of the plan often vanish, so the developer assumes any built-in limit would do the same.

The limit on Claude's advisor tool works differently. In this Messages API beta, an executor such as Claude Sonnet 5.6 consults a stronger advisor, and `max_tokens` on the tool definition caps each call:

```json
{"type": "advisor_20260301", "name": "advisor", "model": "claude-opus-5-6", "max_tokens": 2048}
```

The server tells the advisor how many tokens it has left, so the advisor shapes its answer to fit. Truncation is still possible. On Anthropic's hard reasoning benchmark (n = 40 for each configuration), about 0% of calls were cut at 2048 and about 10% at 1024, the minimum.